A built-in Claude Code plugin that is on by default may be off because an earlier bulk disable switched it off. Running `claude plugin enable cc-plugin-<name>@builtin` restores it. From version 2.1.353, such default-on built-in plugins are left untouched by the bulk command, which is:

```bash
claude plugin disable --all
```